# Change request: enabling Claude Sonnet 5.6 behind an internal gateway on Amazon Bedrock

**Current state.** Product teams send requests to a shared gateway. The gateway adjusts each request according to its model ID and forwards it to the `bedrock-mantle` endpoint of Amazon Bedrock.

**Requested change.** Offer Claude Sonnet 5.6 through the gateway.

**Item 1: the ID.** Register `global.anthropic.claude-sonnet-5-6`. The short form `claude-sonnet-5-6` belongs to the Claude API, Claude Platform on AWS, Microsoft Foundry and Claude Models on Google Cloud (Anthropic managed and Google managed). Bedrock is the exception among these platforms.

**Item 2: the endpoint.** The Bedrock ID is for `bedrock-runtime`, the endpoint behind the `InvokeModel` and `Converse` APIs. Read the supported models of `bedrock-mantle`. If Claude Sonnet 5.6 is absent from them, traffic for this model goes to `bedrock-runtime`. *Precondition:* list the features that product teams use, token counting for example, and verify support for each before changing endpoints.

**Item 3: routing.** Under the `global` prefix, AWS may send a request to any part of the world. Should any team need requests kept in one geography, it needs that geography's prefix. *Precondition:* verify that Claude Sonnet 5.6 takes the prefix, which isn't guaranteed.

**Item 4: the gateway release.** Because the gateway shapes requests by model ID, it must run a release that recognizes the new ID. An older release might attach settings that Claude Sonnet 5.6 rejects, even when the calling code is correct. The same applies to any framework that adapts requests this way.

**Item 5: client libraries.** Teams that refer to models through SDK constants get the Claude Sonnet 5.6 constant by updating to the latest version of their SDK.

**Rollout order.** Clear both preconditions, upgrade the gateway, then announce the ID.